A freelance bookkeeper has heard that Claude can work inside a Google spreadsheet, and he wants to know whether he qualifies before he plans his month-end close around it.

The product is Claude for Google Workspace, the extension that puts a Claude sidebar in Google Docs, Sheets, and Slides. It has two requirements, and he needs to meet both.

The first concerns his Claude account: the extension is available in beta for Pro, Max, Ultra, Team, and Enterprise plans. The second concerns Google: he needs a Google account that is allowed to install Google Workspace Marketplace apps, because the Marketplace is where the extension is distributed.

An eligible Claude plan does not settle the Google side. If his account's organization blocks Marketplace apps, a Google Workspace admin has to allow or install Claude first.